**`path_prefix` in `find_one_by`**

`path_prefix` is a field of `find_one_by` in the Anthropic Terraform provider's `anthropic_beta_memory` data source. It returns only memories whose path starts with the given prefix, and omitting it lists the whole memory store. The prefix must end with `/` and matches whole segments: `/notes/` matches `/notes/todo.md` but not `/notes-archive/todo.md`. The value appears in request URLs, so it must not include secrets or personally identifiable information.

```hcl
find_one_by = {
  path_prefix = "/notes/"
}
```